**Where a SaaS renewal date goes after contract review**

A renewal date and its notice window are not meant to stay only in the review memo. In the commercial-legal plugin of Anthropic's claude-for-legal repository on GitHub, Claude is told to hand these two items to the renewal-tracker skill once it locates them in a subscription contract. Anyone who needs the full list of register fields can read `skills/renewal-tracker/references/renewal-register.yaml`, which holds the schema. The instruction to make this handoff comes from saas-msa-review, the plugin's skill for reviewing SaaS and subscription agreements.